For Anthropic's text watermark, carried by text from supported Claude models, the remedy for library-supplied sampling parameters is removal. A developer who needs the watermark looks in two places, the settings of the framework or client library and the request body it sends to the Claude API, and takes out every one of `temperature`, `top_p`, and `top_k` that the library sets. This applies to Claude Opus 4.6, Claude Sonnet 4.6, Claude Opus 4.5, Claude Sonnet 4.5, Claude Haiku 4.5, and Claude Opus 3 (model access on request).